**Reading a label like `/commit (project:git)`**

An entry such as `/commit (project:git)` in Claude Code's `/help` tells you where the slash command's file lives: `.claude/commands/git/commit.md`. Similarly, `/build (project:ci)` corresponds to `.claude/commands/ci/build.md`. The folder name shows up in the parenthesized label, and the command itself is still invoked as `/commit` or `/build`. Grouping files this way keeps categories together and helps people locate related commands. The command-development skill in Anthropic's plugin-dev plugin calls the arrangement a namespaced structure.